A finance chief at a retail chain is puzzled. Last year staff used AI to answer questions and nobody asked for new controls, yet now the IT team wants a budget line for supervising agents. He asks what changed.

Anthropic gave its answer on September 28, 2026, when it explained why it collaborated with NVIDIA on agent security. Companies, it said, are moving from using AI to answer questions to deploying agents that handle complex work across business units, use proprietary data and take actions on behalf of users. As models improve, agents find more uses and get more access. In Anthropic's words, "The more access an agent has, the more its company needs to control and check what it does."

The collaboration addresses this by pairing Claude Managed Agents, Anthropic's APIs for deploying agents, with NVIDIA OpenShell, which controls what an agent can execute and reach.